`agent_with_overrides` is the Claude Managed Agents selector that Anthropic's road trip planner quickstart uses to create every session, in `src/app/api/session/route.ts`. The app's model picker adds a `model` override to the selector, which reruns the same stored agent on a different model. There remains one agent, with no per-user copies and no new versions created by the override.